A bookshop owner sends a monthly email to her customers and already talks through her promotion ideas with Claude. She wonders whether Claude could work with the account where her campaigns and contacts live, so that she can stop describing them from memory.

Her account is with Brevo, and the Claude marketplace lists a Brevo plugin at claude.com/marketplace/plugins/brevo. The plugin connects a user's Brevo account to Claude. Its tagline names three jobs: "Analyze campaigns, know your audience and create drafts". For the bookshop, that means reviewing how past email campaigns performed, looking up contacts and audience segments, and having Claude draft new email or SMS campaigns that are saved to Brevo for her review. She starts from the "Add to Claude" link on the listing page, which opens in a new tab.